**`client.beta.sessions.create` with a file reference (Python)**

In the Python SDK, `client.beta.sessions.create` creates a Claude Managed Agents session (beta) and accepts a `metadata` argument that can hold a file reference for a self-hosted sandbox:

```python
session = client.beta.sessions.create(
    agent=agent.id,
    environment_id=environment.id,
    metadata={"input_file": "s3://my-bucket/data.csv"},
)
```

Here `agent` and `environment` are objects you already have. The call stores the S3 path under the key `input_file`. It doesn't mount the file, so your spawn script or `--on-work` handler reads the path and stages the file.